**Upgraded Claude apps gateway to v2.1.354 and now requests hang or fail. The log has `EPROTO: The TLS handshake failed`, then `all upstreams failed`. Nothing else in our setup changed. Is there a way to get the old behavior?**

There is. From v2.1.354 onward, the gateway opens TLS connections using a P-384 key exchange where it previously used X25519. An upstream or proxy that closes or ignores those connections causes failed or hanging requests. The log shows `all upstreams failed`, for example after the `EPROTO` line you saw or after `ECONNRESET: The socket connection was closed unexpectedly`.

To return to X25519, add this to the gateway's environment variables:

```bash
CLAUDE_GATEWAY_KEY_EXCHANGES=X25519MLKEM768:X25519:P-256:P-384:MLKEM1024
```